A developer or company may publish a Model Context Protocol (MCP) SDK under their own GitHub account or organization. Such a third-party or community SDK sits outside the modelcontextprotocol GitHub organization, and that location settles the governance question. The MCP SDK Working Group, which oversees the official MCP SDKs, does not govern it.